A health services researcher named Devraj is planning a project on clinicians across several states. Before he connects Claude to any provider data, he wants to know who is included. A dataset limited to one region would not serve him, and he also wonders whether providers in Canada would appear.

The NPI Registry listing in the Claude marketplace states the scope directly. According to that listing, the US National Provider Identifier (NPI) Registry contains "information about all HIPAA-covered healthcare providers in the United States." The description has two conditions: the providers are HIPAA-covered, and they are in the United States. Devraj's multi-state project falls within that geography, while the listing makes no mention of Canada or any other country.

Claude gets access to this registry through the NPI Registry Connector, which Devraj can add with the listing's "Add to Claude" link.